A property manager named Dana writes to a service company asking whether it can cover all six of her buildings. The owner's old habit was to fire back a polite note and answer properly later.

The gotchas file of the speed-to-lead skill, part of Anthropic's Small Business plugin, tells Claude to skip that note and answer the question the prospect actually asked. A line like "Thanks for reaching out, we'll be in touch shortly" is what the prospect already assumed would happen. According to the file, it buys nothing and burns the one moment when a real answer would have won the job.

The file's good version reads:

```
Hi Dana,
Yes — we cover multi-building portfolios on one service plan, and six is well
inside what we handle.
I could walk the sites Thursday morning or Friday after 1. Either work?
```